**URL policy approval applies to one URL, not to what follows**

The URL policy (`url_policy`, TypeScript: `urlPolicy`) of the browser toolset, in beta in the Anthropic Python and TypeScript SDKs, examines the URL in a `navigate` call and nothing else. After an allowed page loads, five routes can still carry the browser to a host the policy would reject: an image, a script, a redirect, a link Claude clicks, and a form Claude submits. To block those hosts, apply egress rules, meaning outbound restrictions enforced by the container's network.